A directory specialist at a manufacturer runs the Claude Office add-in on the company's own Entra app and has started delivering per-user settings as directory extensions registered on that app. She wonders whether she can move everything there, including the sign-in settings and a long list of access rules.

Nearly everything can move. With a bring-your-own Entra app, according to the `update-user-attrs` command of the `claude-for-msft-365-install` plugin, any config key works as a directory extension except six: `entra_sso`, `graph_client_id`, `graph_cloud`, `entra_scope`, `gateway_auth_source` and `allow_1p`. The add-in reads those from the manifest only, so they stay there.

Her access rules meet a different obstacle. Extension values are still limited to 256 characters, and most `access_policies` arrays are longer than that. A value over the limit goes in the manifest or in the response of a bootstrap endpoint, the hosted service that returns config to the add-in.